Two attendees sharing a table are stuck. One types a greeting to the agent and nothing happens. The other ran an analysis, but no row appeared for her company. Anthropic's Research Desk workshop for Claude Managed Agents covers both symptoms.

A silent greeting points to TODOs 1–2, the first code stubs that participants fill in. TODO 1 sends the `user.message` event in `src/lib/orchestrator.ts`, and TODO 2 connects the event stream in `src/app/api/desk/stream/route.ts`. The dev-server log shows the TODO error. After filling them, he restarts `npm run dev`.

A scorecard missing from the table means that its analyst session produced no valid `scorecard.json`. The dispatch card shows the failure, and the session link shows her what the analyst actually did.